"Daily workflows" is the third part of Claude Code 101, a Claude Academy course. It covers three topics, with one lesson for each: "The explore → plan → code → commit workflow", "Context management" and "Code review". The part follows "Your first prompt" and comes before "Customizing Claude Code", so learners who take the lessons in order reach it after the installation lesson.